**Troubleshooting reference: profile-grant rejections from srt's Windows `initialize()`**

On Windows (alpha), Anthropic Sandbox Runtime (srt) lets sandboxed commands read per-user tool directories through a profile grant recorded on disk. Before diagnosing an error, check the state with `SandboxManager.getWindowsProfileRead()`. A result of `'absent'` means no grant is recorded (skipped at install or removed with `profile forget`); sessions then run as they would without the feature, and `initialize()` will not create a grant. A result of `'granted'` means the grant is current.

| Error | Cause | What follows |
| --- | --- | --- |
| `profile_grant_outdated` | A recorded grant cannot be relied on: an unfinished run, a release with another readable/excluded list, another profile directory, or a record that is unreadable or missing its exclusion list | Run `grantWindowsProfileRead()` or `windows-install` again, or `forgetWindowsProfileRead()` to go without |
| `srt_win_timeout` | The automatic re-run of the grant took longer than 30 minutes, the limit it shares with the install | No session starts; the next start skips completed trees, though a single tree is walked again from its top |
| `profile_grant_blocked_by_session` | Another sandbox session or command was running when the re-run was needed | The re-run needs none running |

The last two rows concern the automatic refresh, in which `initialize()` runs the grant again before a session starts. Any refresh that does not finish, whether it fails, times out or is blocked, makes `initialize()` reject with a typed error. Objects that have changed since they were recorded are handled during the run: one that no longer exists is simply dropped, and one that has moved loses its entry where it now is.

A slow start is not necessarily a failure. The refresh can take minutes on a large profile, once, and passing `onWindowsProfileGrantProgress` in the options of `initialize()` lets a host tell the user why the session has not started.